# How to Adjust Claude Code for Windows and WSL

**Point Claude Code at Git Bash (Windows only).** When Git Bash is installed but missing from your PATH, set `CLAUDE_CODE_GIT_BASH_PATH` to the location of `bash.exe` before launching. In PowerShell, substituting your own install location for the example path:

```powershell
$env:CLAUDE_CODE_GIT_BASH_PATH = "D:\tools\Git\bin\bash.exe"
claude
```

**Confirm the path was accepted.** Claude Code ignores the variable in two cases: the path doesn't exist, or the file has a name other than `bash.exe`, `sh.exe`, `bash` or `sh`. It then auto-detects Git Bash as though the variable were unset and logs a warning, which you can see by running with `--debug`.

**Account for older versions.** Before v2.1.219, a nonexistent path made Claude Code exit at startup. Those versions also ran any existing file at the path as the shell, with no check that it was bash or sh.

**Check the search timeout on WSL.** Searches by the Glob and Grep tools time out after 60 seconds on WSL, compared with 20 seconds on most platforms. To change the limit, set `CLAUDE_CODE_GLOB_TIMEOUT_SECONDS` to a number of seconds in the WSL shell:

```bash
export CLAUDE_CODE_GLOB_TIMEOUT_SECONDS="120"
claude
```

**Override the IDE host only if you need a different address.** Claude Code works out the address for reaching the IDE extension by itself, and that auto-detection covers WSL-to-Windows routing. `CLAUDE_CODE_IDE_HOST_OVERRIDE` replaces the detected host address with one you supply.